Noor, a data analyst, asked a Claude Code session on her company's servers to launch a long-running labeling script that calls the Anthropic API. It worked for a while, then every call came back with a 401.

On a Claude Code self-hosted runner behind the self-hosted Agent Proxy, one cause of a 401 from the Anthropic API in a program that a session started is a stale token. The program read the token before the session's token refreshed and is still using the old value.

The fix is to have the session start the program again. Noor can ask Claude in that session to stop and relaunch the script. A stale token is only one possible cause of this 401, so if the error persists after the relaunch she should look for another.